**Help desk script: "My request for more Claude usage was turned down"**

Admins of Claude Enterprise organizations can adapt these replies. They describe spend limit increase requests, which admins review through the Spend Limits API, an API offered to Claude Enterprise organizations only.

**Member:** Do I have to wait before I ask again?

**Admin:** No. A `denied` request blocks nothing, so you may send another immediately. Only a `pending` request stands in the way of a new one, and each member can have one of those at most.

**Member:** Can you reopen the old one, or file a new one for me?

**Admin:** Neither is possible. Of the three statuses, `pending`, `approved` and `denied`, the last two are terminal. Requests also cannot be created through the API. One comes into being when you click **Request more usage** in claude.ai. I can, however, raise your spend limit directly whenever I choose, denial or not.

**Member:** What did you see when you decided?

**Admin:** While a request is `pending`, it normally includes `spend_summary`, a live view of your current effective spend limit and what you have spent so far this period. That field might be `null` if it could not be computed. Once a request is approved or denied, `spend_summary` is `null`, so your closed request doesn't show those figures.

**Member:** Why didn't I get an email about the denial?

**Admin:** Anthropic sends one by default for both approvals and denials. Our tool passes `suppress_notification: true` on the deny call, which stops that email, because our own system sends you the notice instead.